**Cache-read token count (Claude API)**

The cache-read token count in a Claude API response's usage data shows whether prompt caching, the reuse of a stored prompt prefix, is working. It stays at zero when caching is off, and also when the prefix is unstable between calls. On a hit, later calls report a count covering the whole prefix. In Anthropic's Python SDK, the usage data is on the response object:

```python
r = client.messages.create(
    model=MODEL,
    max_tokens=512,
    system=SYSTEM_PROMPT,
    messages=messages,
    cache_control={"type": "ephemeral"},
)
print(r.usage)
```